**Three-step check after saving a bucket in the Claude Console**

To be sure that a bucket selection for Enterprise Frontier Safeguards (beta) was saved, work through a short escalation. First, look for **My organization** in the workspace's side panel on the **Workspaces** page. Second, if it isn't there, go back to **Data retention** and click **Save** once more; no edits are needed. Third, when re-saving is impossible or doesn't help, hold real traffic and reach your Anthropic account team. The field to read throughout is **Case review by**.